Lena runs automation for a small logistics company. A partner gave her an MCP server address and one fixed token, and so far she has kept that token in a notes file. In the Claude API's Managed Agents beta she can store it as a static bearer credential in a vault, using Create a Credential (`POST /v1/vaults/{vault_id}/credentials`). The request body looks like this:

```json
{
  "auth": {
    "token": "bearer_exampletoken",
    "mcp_server_url": "https://example-server.modelcontextprotocol.io/sse",
    "type": "static_bearer"
  },
  "display_name": "Example credential",
  "metadata": {
    "environment": "production"
  }
}
```

Inside `auth`, she sets `type` to `static_bearer`, puts the partner's token in `token` and the server address in `mcp_server_url`. `display_name` gives the credential a readable name, and `metadata` carries key-value tags. The example request also sends the header `anthropic-beta: managed-agents-2026-04-01`. The token will not appear in the response, since sensitive fields are never returned.